A `tool_result` content block is how a client reports a tool's output back to Claude in the Claude API. It closes a three-step sequence that begins when a response has a `stop_reason` of `"tool_use"`. First, the client extracts the tool name and input from Claude's request. Second, it executes the tool code client-side. Third, it sends Claude a new message containing the `tool_result` block. The evaluation set of the Claude Cookbook's retrieval augmented generation guide (July 2, 2024) describes this workflow.